The error handler in a podcast transcription editor searches failure messages for the word "revoked" and, on a match, marks the studio's account as disconnected. Studios that never disconnected keep getting flagged.

This editor bills studios through linked billing, a beta Claude Platform OAuth feature in which a connection ties a customer's Claude organization to one of the app's user profiles. When the app refreshes a customer's OAuth tokens, the earlier access token is revoked. A request that still carries the old token gets 401 `authentication_error`, and "revoked" in `error.message` is not enough to show that the connection ended.

The handler should resend with the studio's newest access token, or refresh the tokens. It should ask the studio to link again only if the profile shows as **Unlinked**, no refresh token is held, or the refresh returns `invalid_grant`.